**Say my agent's workflow wants 200 documents reviewed, one agent apiece. Does Claude Managed Agents throw an error for too much parallelism?**

It waits instead. A workflow run, the execution of a program the agent wrote to coordinate many agents (dynamic workflows, beta), has up to 64 threads working at once. With 64 at work, the run creates no more threads until one finishes, so the later documents start as earlier threads complete.

The API doesn't guarantee the number 64, so avoid building timing or capacity logic that depends on it. The session's child-thread limit isn't a constraint here, because a run's threads are exempt from it. A separate cap applies to the total: a workflow can start 1,000 agents over its run's whole life.